A fix for a vulnerability can bring in problems of its own, so the agent that drafts a patch isn't the only one that looks at it. A second, independent agent examines the diff for whatever the change might add and, where possible, runs the project's test suite. Only after that step does the patch reach you. This pre-delivery review is part of the fix flow in the Claude Security plugin, which turns scan findings into patches inside Claude Code.